**Isn't the Claude desktop app just the chat window on my computer?**

Chat is only one part of it. The Claude desktop app offers three ways of working with Claude. Chat is for working turn by turn, in a back-and-forth conversation. Cowork is for handing work off to Claude. Claude Code is for building software. To pick one, match it to what you need: use Chat when you want to go back and forth, Cowork when you want to hand a piece of work over, and Claude Code when you're building software.